Staff at an architecture practice complain about approving every upload, so the office's IT lead considers removing the prompt. The setting is `toolPolicy` in the `managedMcpServers` entry of Claude Desktop's local Microsoft 365 connector:

```json
{
  "toolPolicy": {
    "sharepoint_update_file": "allow"
  }
}
```

He should know what this permits. In Claude Desktop 19.9903.0 or later, Claude can save a file from the device to SharePoint or OneDrive by passing only its path to `sharepoint_upload_file` or `sharepoint_update_file`, and Claude Desktop sends the content. When either tool is set to `"allow"`, that save happens in the Claude tab without the user being asked. Claude can therefore replace a shared file, such as a project schedule that the whole team uses, with content that Claude itself hasn't read.